**Q: Biggest traps when building an MVP with AI tools?**

Anthropic's Founder's Playbook for AI-native startups lists four challenges at the MVP (minimum viable product) stage:

- **Agentic technical debt:** debt that compounds as AI sessions re-derive foundational decisions that were never written down.
- **Falling for false product-market fit:** mistaking impressive early numbers for real market need.
- **Zero-friction scope creep:** adding one more feature because building feels effortless and nearly free.
- **"Insecure by inexperience":** rushing to market without understanding fundamental security principles, which exposes users to preventable risks.

The guide calls speed and judgment a founder's prime directives at this stage. The test is building the right thing, the right way, fast enough to matter, without cutting corners that cost you later.